The escalation question in the cold-start-interview skill (employment-legal plugin, Anthropic's claude-for-legal repository) asks who signs off when a review finds something needing someone more senior. Its examples are a termination with discrimination or retaliation risk, an investigation that escalates, a classification call at the edge, an accommodation denial, or a decision above the user's authority. The user gives a name, a role, or "I decide myself." The answer feeds escalation routing in `/termination-review`, `/worker-classification`, `/investigation-open` and every other skill, and is saved in the plugin config as `## Practice setting` or within `## Who we are`.